A privacy analyst drafting his team's handoff rules asks which events should never wait for someone's judgment about whether they are serious enough.

The escalation table in the practice profile template of the privacy-legal plugin, from Anthropic's claude-for-legal GitHub repository, marks two issue types "Always". Neither has an entry in the "Handle at" column; both go straight to escalation:

```markdown
| Issue type | Handle at | Escalate to | When |
|---|---|---|---|
| Regulator contact | — | [GC + you immediately] | Always |
| Suspected breach | — | [Security + you + GC immediately] | Always |
```

GC is the general counsel, and "you" is the plugin's user. Contact from a regulator goes immediately to the GC and the user. A breach goes immediately to Security, the user and the GC, and it needs only to be suspected. The table's other three rows escalate only on named conditions.